An email code is the sign-in method used when connecting a custom merch design plugin from the Claude marketplace. The user signs in with that code at the time they connect the plugin. The plugin in question is Merch Maker, listed at claude.com/marketplace/plugins/merch-maker under the tagline "Turn an idea into merch," which designs items such as team shirts and event hoodies in the chat.